**Q: Am I reading it right that the MCPB schema check in mcp-server-dev only looks at headers and doesn't print the schema?**

You are. The `versions.md` file in Anthropic's mcp-server-dev plugin checks the manifest schema for MCPB, the bundle format that packages a local stdio MCP server with its runtime, using this command:

```bash
curl -sI https://raw.githubusercontent.com/anthropics/mcpb/main/schemas/mcpb-manifest-v0.4.schema.json | head -1
```

The `curl -sI` part fetches the headers of the schema file, and `head -1` prints only the first line. The URL points to the v0.4 schema on the main branch of the `anthropics/mcpb` repository, the version that the plugin's `build-mcpb` skill documents. That pin was last verified in 2026-03.